The `claims` object in a federation rule's `match` block should hold two entries when the rule admits a Google Cloud workload to the Claude API through Workload Identity Federation (WIF). The first, `sub`, is the Google service account's numeric unique ID. The second, `email`, is the account's readable address. Google never reuses a unique ID, so including `sub` keeps the rule protected if the service account is deleted and a new one later appears under the same email.

```json
"claims": {
  "sub": "104892101234567890123",
  "email": "inference-worker@my-project.iam.gserviceaccount.com"
}
```